The Founder stage was one part of Code with Claude: Extended San Francisco, Anthropic's May 7, 2026 event. It featured founders and technical leaders from startups built on Claude, who were to walk through the bets they made, the road from prototype to first revenue, and their judgement calls. Anthropic framed the stage with the idea that when anyone can build, the founder's edge is knowing what to build and sticking with it.